Continuing work on a colleague's feature branch requires telling Claude Managed Agents (beta) not to use the repo's default branch, which is what a mounted GitHub repository otherwise gets. A branch is selected by name with `{type: "branch", name: "..."}`. An exact commit is selected by its hash with `{type: "commit", sha: "..."}`. Either object is the value of `checkout`, an optional field on the `github_repository` resource.